**How strict is email matching for testers on a Sign in with Claude app? My tester signed up for Claude as `name+test@example.com`, and I listed her base address.**

It's exact apart from letter case. Each entry under **Test users** is compared with the Claude account's address, so `NAME@example.com` and `name@example.com` match each other, but a plus suffix makes a different address. Listing `name@example.com` won't let in an account registered as `name+test@example.com`.

To fix it, open the app's **Settings** tab in the Claude Console, enter `name+test@example.com` under **Test users**, click **Add**, and then click **Save changes**. Until she's listed correctly, she sees a message that the app is in testing. Sign in with Claude is currently in beta.